# Questions and Answers: Claude Desktop on Linux in July 2026

**Which Linux systems did Claude Desktop reach first?**
Version 1.17377.1 (2026-06-30) made the app available for Debian and Ubuntu on x64 and arm64 as a .deb package.

**How do new versions arrive?**
Automatic updates came a week later, in v1.19367.0 (2026-07-07), by way of the Anthropic apt repository. New versions of the app arrive with the ordinary upgrade command:

```bash
apt upgrade
```

**Can updates happen without someone running that command?**
Yes, on machines where unattended upgrades are enabled. The release covered that route too.

**I already use the Claude Code CLI on this machine. Can the app show those sessions?**
The Code part of Claude Desktop gained a Troubleshooting option for this in v1.20186.0 (2026-07-09). It finds Claude Code command-line sessions on the computer and imports them into the session list.

**Our third-party (3P) deployment collects OpenTelemetry data. Can Linux machines send Cowork telemetry over gRPC?**
Version 1.20186.0 added export of Cowork task telemetry with this setting:

```text
otlpProtocol: grpc
```

That support covered Linux and macOS, and it applied only when no network proxy is configured. Windows was not among the platforms named, and a Linux machine with a configured proxy fell outside the condition. The addition was specific to third-party deployments.